**How to Supply Data to marketing-monday**

The marketing-monday skill in Anthropic's Small Business plugin builds a weekly growth brief from whichever business tools the owner has linked to Claude through connectors.

**Start with one core connector.** Any one of PayPal, Shopify, or HubSpot is enough to run the skill.

**Add layers if you have them.** Apollo, Clay, Mailchimp, Square, Stripe, and TikTok Ads each add a layer. Two of them come with reporting rules:

- *TikTok Ads* supplies the paid layer through `growth-pulse`, the skill that checks whether the growth engine is working. It contributes last week's spend, results, and cost per result beside the sales trend. These figures are reported as the platform's own claim next to the CRM's lead count and are never blended with it.
- *Mailchimp* supplies the email channel: campaign analytics with revenue attribution and audience-growth numbers. Its `get_capabilities` call needs `user_request` and a `category`. Mailchimp is read-only in this brief, so nothing is drafted or sent. Its attributed revenue appears as the email channel's own claim beside the platform and CRM numbers, never merged into one figure.

**Use files when nothing is connected.** CSV exports and pasted reviews go in instead, and the competitor scan runs web-native with no connector at all.

**Know the default windows.** The growth pulse covers the last 7 days and reviews cover the last 90 days. The competitor watchlist, the owner's saved list of competitor names, is checked for changes since the last run.